Searching across both documentation and code snippets, loading a documentation page in full, seeing which docsets are installed, and turning on full-text search for particular docsets are four tasks that can be done from Claude through one marketplace plugin. Docsets are the documentation sets held in a macOS API documentation browser named Dash, and the plugin that brings these tasks to Claude is the Dash plugin.